**Two of our three tunnel installs are on the new certificate. Is there a grace period if our Owner revokes the old CA today?**

There is none. Once a certificate authority (CA) on a Claude Enterprise MCP tunnel is revoked, requests fail immediately on any install that still uses it. Your third install would stay broken until an Owner adds that CA again or you replace it there.

Finish the rollout so that all three installs serve the new certificate, then test the tunnel with a tool call. When that test passes, ask an Owner to open the tunnel's page from **Organization settings > Tunnels** in claude.ai and, under **Certificates**, revoke the CA whose fingerprint matches the old one you recorded.